**Q: I think `{PARTIALS_FIN}` in the /math-proof:siege finalize instructions is often just blank. Is that so?**

Yes. In the FINALIZE BRIEF of the math-proof plugin's siege skill, this placeholder is empty in the SHORT tail and whenever R < ESC_ROUND. SHORT and FULL are the skill's two tails after the rounds, R is the final round's number, and ESC_ROUND is the round from which larger waves of questions become possible. Text is filled in only in the FULL tail with R ≥ ESC_ROUND. It then limits the "Other routes" section of `proof.md` to routes only sketched or not pursued. Every PROVED reduction, reformulation or special case that bears on the goal belongs in the body instead, written out in full, the most general first.